`mock`, in the Claude Code mod testing kit `claude-code/testing`, answers the world beneath a mod from memory, noun by noun. Each member is a plain function over `on` that registers hooks where the test calls it:

```ts
mock.env(on, variables)   // for $.env
mock.store(on, entries)   // for $.store
mock.clock(on)            // for $.clock
```

The mock clock has an `advance(ms)` method. As the clock crosses a wait the mod asked for through `$.clock.sleep`, `after` or `every`, that wait is resolved.